**Decision guide: blocking, asking and approving in Claude Code 2.1.318**

Several changes in Claude Code 2.1.318 affect what is allowed to run and who is asked.

**If you want to block an MCP server or connector,** check whether a URL entry in `deniedMcpServers` covers it. From 2.1.318, URL entries also block Anthropic-provided servers whose upstream URL matches. They block connectors in cloud sessions and on self-hosted runners too, where the session is given the connector's own URL. Otherwise, deny the connector by name.

**If you are creating an agent with `/claude-api managed-agents-onboard`,** decide whether the new default suits you. The agent's built-in tools, and a quickstart template's MCP tools, get the `auto` permission policy, labelled "Judge risky actions". This matches the Claude Console. To opt out, say "run without asking".

**If you set "Switch models when a message is flagged" to "Ask each time",** expect subagents to stop where they would otherwise have switched models.

**If Claude Code writes mods during a session and asks to turn them on,** your answer is now recorded. Whatever a mod attaches at `prompt.submit` stays in the user's turn and no longer goes out as a system message.

**If you review rules in `/permissions`,** note that three views moved to the standard dialog: rule details, built-in rules and the delete confirmation. Pressing Ctrl+C twice in those views now goes back or cancels. It no longer quits Claude Code.